**Q: I work in a legal department and I'm new to all this. Did Cyera's lawyers get anything out of Claude Cowork?**

They got a Claude Cowork plugin with 20 playbooks that pre-reviews inbound NDAs (non-disclosure agreements), according to Anthropic's case study on the cybersecurity company Cyera. The legal team launched the plugin on day one. Inbound vendor NDAs are assessed against Cyera's positions, checking whether terms overstep or run too weak. Response bullets are then drafted for a lawyer to review and send, so the plugin handles the first pass and a person stays responsible for what goes out.